zoomapps-customlayout-js is Zoom's sample app for custom layouts, hosted on GitHub at https://github.com/zoom/zoomapps-customlayout-js. The Immersive Experiences guide in the Zoom plugin for Claude, which covers replacing the gallery view by means of the Zoom Layers API, points to it in its list of detailed guides. That list also names a Layers Immersive Example with complete podcast layout code, a Layers API Reference for all drawing methods, and a Camera Mode Example for virtual camera overlays.